Claude Fable 5 was added to the Claude Desktop model picker in v1.17377.2, released on 2026-07-01. The change applied to third-party (3P) deployments, and only to organizations that had access to the model. It was the one user-facing change in that release: the General, Code and Cowork parts of the notes each reported no user-facing changes.